**Sending versus receiving 720p in an embedded Zoom meeting**

Six platforms can both send and receive 720p video in a Zoom meeting embedded in a web app: Chrome, Firefox, Safari, Edge, iOS and Android. The difference between the two directions is a prerequisite. Outgoing 720p depends on SharedArrayBuffer on each of the six, while incoming 720p is listed without that requirement. That is the position of the zoom-meeting-sdk-web skill in the partner-built Zoom plugin, as set out in its browser support matrix for the Zoom Meeting SDK for Web.